Claude Fable, Claude Opus, Claude Sonnet and Claude Haiku are the model families served on Claude Platform on AWS, where Anthropic runs inference and AWS handles authentication and billing. Fable comes in versions 5.2, 5.1 and 5. Opus spans 5.6, 5.5, 5, 4.8, 4.7, 4.6 and 4.5, and Opus 4.5 is deprecated. Sonnet is offered as 5.6, 5.5, 5 and 4.6, and Haiku as 5.5 and 4.5. Each ID joins the family and version with hyphens: `claude-fable-5-2`, `claude-opus-4-8`, `claude-sonnet-5`, `claude-haiku-4-5`.